**Google-managed or Anthropic-managed: does it matter for structured outputs?**

*We're picking between the two Google Cloud offerings and need Claude's replies to follow a JSON schema.*

Availability won't decide it for you. Structured outputs have stable status on Claude Models on Google Cloud in both forms, Anthropic managed and Google managed. The feature is also stable on each of the other supported platforms:

- Claude API
- Amazon Bedrock
- Amazon Bedrock (bedrock-runtime)
- Claude Platform on AWS
- Microsoft Foundry

That makes seven platforms in total. The model you choose can still matter, because some schema rules and limits differ on Claude 5.5 and earlier models.